Legal documents, claims data and hospital financial data are three kinds of material that startups have assigned to agents. Summaries of thousands of legal documents are produced by subagents at Crosby. Anomalies across sites are flagged through sweeps of claims data at Commure. Warning signs that an analyst team could not catch in time are sought through continuous mining of hospital finances at Translucent. All three examples appear in the August 2026 "Claude Code guide for startups" from Anthropic.